A storage engineer at an engineering consultancy hears that safeguards data from some Workspaces may now have to live in External Storage. Before planning anything, she wants the exact rule as last set.

The Compliance API activity feed gives it. In `GET /v1/compliance/activities`, an `org_workspace_policy_updated` activity records an update to the organization's Workspace Policy, and its `safeguards_storage` field covers whether a Workspace that retains inference data must keep its safeguards data in External Storage, and which storage it may use, after that update. She reads its `type`:

- `optional`: External Storage is not required for this purpose.
- `required_any`: a Workspace retaining inference data must use External Storage for it, and any storage qualifies.
- `required_specific`: it must use listed External Storage, or storage bound to its user profile.

The field can be null and shows up only when the organization is enabled for it. Copies of transcripts and cases are covered by a separate field, `transcripts_storage`.